A real-estate software company has its own way of preparing property brochures, and a developer there wants to package that know-how as a custom ability for the agents she builds on Claude. Right now it lives in scattered notes that she pastes into each project, and she would like to create and keep track of it from code.

On the Claude API, the Skills API is where this belongs, since its purpose is creating and managing custom agent skills. Her brochure procedure would become one such skill.

The Skills API lives under `/v1/skills` at `https://api.anthropic.com`. She creates a skill with `POST /v1/skills` and uses `GET /v1/skills` as she manages the set. Direct HTTP calls to either endpoint need authentication, an `anthropic-version` header and `content-type: application/json`.